**Q: New here. How do I get at the actual HTTP response from the Claude API PHP SDK, and is it different for beta calls?**

Insert `->raw` before the method name, as in `$client->messages->raw->create()`. The PHP SDK has no `withRawResponse()` method, so `->raw` is the route to the HTTP response.

The calling style changes too. Raw methods take a single array whose keys are the usual camelCase names, and named arguments aren't used:

```php
$response = $client->messages->raw->create([
    'model' => 'claude-opus-5-6',
    'maxTokens' => 1024,
    'messages' => [['role' => 'user', 'content' => 'Hello']],
]);
```

Beta calls follow the same pattern through `$client->beta->messages->raw`, with `'betas'` added as one more key in the array. Call `$response->parse()` whenever you want the normal result.